**GET `/v1/compliance/apps/sessions/remote/{claude_remote_session_id}/messages`**

```
GET /v1/compliance/apps/sessions/remote/{claude_remote_session_id}/messages
```

Titled "Retrieve remote session messages", this endpoint of Anthropic's Compliance API returns the transcript of one remote session, which is a Cowork session that runs in an Anthropic-managed cloud environment. The session is chosen by the `claude_remote_session_id` value in the path. The transcript contains user prompts, assistant responses, and tool calls and results. Thinking blocks and images are not included.